For a garden-center support bot, a developer is building a dashboard and needs to know what healthy token counts look like in the middle of a chat. The bot uses Claude prompt caching on the Messages API with four `"cache_control": {"type": "ephemeral"}` breakpoints: tools, instructions, RAG documents (retrieved plant-care guides) and the final user message. Consider a later request that only adds a new user message and moves the fourth breakpoint onto it. Its usage reads as follows:

- `cache_creation_input_tokens` holds the new user message plus the previous assistant turn, the fresh piece of conversation being cached.
- `cache_read_input_tokens` holds everything cached before: tools, instructions, RAG documents and the previous conversation.
- `input_tokens` stays near 0, because it counts only tokens after the final breakpoint.

These values assume that earlier content is unchanged and still within the cache lifetime.